A user who wants to attach something in one of Claude's mobile apps begins by tapping "+" and then picks a source for the upload. The available sources are "Files," "Photos," and "Camera," in Claude for Android as well as in Claude for iOS. If an iOS user looks for "Files" and sees "Add files" instead, that is the same option, since certain versions of Claude for iOS use that label.